An embedded-systems engineer maintains a small C parser and is considering Rust. He asks what a finished automated port looked like in numbers, including the loose ends it left behind.

The run notes of the Claude Code Migration Kit give those numbers for Run 2, which ported tinyexpr, a ~730-line C expression parser, to Rust on 2026-06-11. The result was a full port. It passed 11/11 translated integration tests. A re-run of the original C smoke suite scored 4,930/4,930 with zero inherited failures. The port left 23 `TODO(port)` markers and 1 `BUG(port)` marker, the tag the kit uses for upstream defects that are reproduced and fixed only after parity. All of the markers were accounted for. A non-engineer drove the run in Claude Code using only the kit's docs.